Fifty milliseconds is the shortest gap that a self-hosted Claude Managed Agents server allows between its database checks for waiting work. A server makes these checks when it has a free turn slot, and it leaves one second between them unless configured otherwise. The interval is configurable only with `store.backend: postgres`, where it's named `scheduler.claim_poll_interval` in the settings file and `CMA_SCHEDULER__CLAIM_POLL_INTERVAL` in the environment.